A customer calls Tunde's plumbing firm with a question about one particular bill. Tunde does not need a summary of the year. He wants to know whether Claude can look at a specific kind of record in his FreshBooks account.

The FreshBooks connector for Claude has six "get" tools in its accounting group, each named for one type of record:

```
accounting__get_client
accounting__get_estimate
accounting__get_expense
accounting__get_invoice
accounting__get_payment
accounting__get_recurring_template
```

The six record types are client, estimate, expense, invoice, payment and recurring template. For Tunde's call, the names that match are `accounting__get_invoice` for the bill and `accounting__get_payment` for money received. He asks Claude in plain language. The connector is read-only, so it answers his question without changing the record.